Whether a developer has to switch caching on depends on which Claude Platform product is in use. With Managed Agents, nothing needs enabling, because prompt caching is always active; cache reads and writes appear in the session's usage, and entries default to a lifetime of 5 minutes. With the Messages API, caching is opt-in, so the request itself must ask for it. That request is made through `cache_control`, placed either on blocks or at the request's top level.